# Troubleshooting: Missing Dimensions in Claude Organization Analytics

These entries cover Get Connector Usage (`GET /v1/organizations/analytics/connectors`, a beta Claude API endpoint for Claude Enterprise organizations that needs a `read:analytics` API key) and two sibling analytics endpoints. On these endpoints, `group_by[]` breaks results out by a dimension and `filter[]` scopes them.

**Symptom: connector rows have no `product` field.**
The field, which names the product behind a row's activity, is optional. It is returned only when the request grouped by product. Add `group_by[]=product`. Scoping with `filter[]=product:cowork` narrows the results, but grouping is what makes the field appear.

**Symptom: you cannot tell which member a connector row belongs to.**
The same rule applies to `user_id`. Request `group_by[]=user_id` and the rows carry a tagged user identifier such as `user_...`. That tagged form is also what the `user_id` filter takes.

**Symptom: a request to `/apps/chat/projects` is rejected after you reuse query parameters from a connector report.**
Check for `product`. The chat projects endpoint has no product dimension, and it rejects a `product` entry whether it appears in `group_by[]` or in `filter[]`. Remove the entry from both parameters.

**Symptom: `/plugins` never shows `chat` or `office_agent`.**
This is expected behavior. Plugin attribution exists on three surfaces only, so the `product` values on `/plugins` are `cowork`, `claude_code` and `chat_cowork_unified`. The last value refers to Chat and Cowork unified, which is Cowork's features inside claude.ai chat. Remove the other two product columns from a plugin report instead of waiting for data to fill them.